The PubMatic MCP (Model Context Protocol) connector for Claude offers three groups of capabilities to PubMatic Publisher accounts. Reporting and insights covers publisher performance and deal troubleshooting. Deal and PMP (private marketplace) operations covers creating, updating, pausing, and resuming deals. Inventory covers creating sites and ad tags. Publishers reach these functions through conversational prompts in Claude once their PubMatic account is connected, and the connector displays only the tools that the authenticated account is entitled to.